When Claude requests several tools in one turn, all the answers can travel back together in one user message. The Claude Cookbook recipe "Tool search with embeddings" (November 24, 2025) does this in Python with the Anthropic SDK. Search hits from its `tool_search` tool and outputs from executed tools are gathered the same way, each tied to its call by `tool_use_id`, in a list named `tool_results` that is appended to `messages` once per turn.

```python
tool_results.append(
    {
        "type": "tool_result",
        "tool_use_id": tool_use_id,
        "content": tool_references,  # or mock_result for an executed tool
    }
)

# after all blocks of the turn are handled
if tool_results:
    messages.append({"role": "user", "content": tool_results})
```